Marcus built a support assistant that chats with staff about incoming tickets, and it reads well on screen. Now his manager wants each ticket's category and priority written into a database table and shown on a dashboard. The assistant's friendly paragraphs don't fit into columns.

This follows from the default behavior of the Claude Agent SDK: agents return free-form text. That suits a chat window, where a person does the reading, but it does not suit cases where a program must consume the output.

Structured outputs are the feature for the second case. Marcus describes the fields he needs in a JSON Schema, passes it to `query()`, and receives typed data that can go directly to his application logic, his database or his UI components. The staff chat can stay as free-form text, while the calls that feed the table and dashboard use a schema.